**Code review: turning Compliance API booleans into "on" and "off"**

This Python helper labels entries from the `updates` array of a `ClaudeOrganizationSettingsUpdated` activity returned by the Compliance API endpoint `GET /v1/compliance/activities`:

```python
def label(update):
    value = update.get("current_value")
    if value is None:
        return "unknown"
    return "on" if value else "off"
```

The helper assumes that true always means the named switch is on and that null carries no meaning. Several Claude Desktop update types break those assumptions.

1. `claude_desktop_workspace_folders_disabled` is inverted. True means "Allow workspace folders", the setting that lets members open folders on their computer in the app, is off. False or null means it is on, so the helper prints the opposite for booleans and "unknown" for a known state.

2. `claude_desktop_extension_directory_hidden` is true when the setting hides the extension directory in members' Claude Desktop apps, and false or null when it does not. Label it "hidden" or "not hidden". The change can come from the "Show extension directory" switch or from "Block all desktop extensions", which also hides the directory.

3. `claude_desktop_extensions_blocked` needs the same null handling when the helper is extended to `previous_value`. True there means "Block all desktop extensions" was chosen before the change, and false or null means it was not.

4. `claude_desktop_organization_required` covers "Require this organization in Claude Desktop", which decides whether members who also belong to another organization must switch to this one in the app. A null `current_value` means the setting is no longer set, so the label should be "off".

5. `claude_computer_use_enabled` is the one case here where the null branch is not needed. Its boolean `current_value` is always set. It tracks "Computer use", which decides whether members whose role allows it may let Claude see the screen and use the mouse and keyboard of their own computer.

Requested change: look up the labels by `type`.